**Best-effort mode: will I always see a 400 when a fallback credit can't be used in a sandbox?**

I assumed that error was guaranteed for Messages API requests from a Claude Managed Agents `limited` cloud sandbox, and planned to watch for it.

**Answer:** It isn't guaranteed. In Claude Managed Agents (beta), redeeming a fallback credit from a `limited` sandbox otherwise produces a 400 that includes `cannot be redeemed from a sandbox with restricted network access; retry without it`. Best-effort mode is the exception: there, the Claude API does not return that 400. A retry that has no appended assistant message runs and is charged at the normal price. A check that watches only for this error will never fire for requests in best-effort mode.